**Do I get to see the text from `draft-announcement` before anything lands in Slack?**

Yes. In the partner-built Slack plugin from anthropics/knowledge-work-plugins, the `draft-announcement` command tells Claude to present the composed announcement to you for review. At that point Claude is also supposed to offer adjustments to three things: tone, length and formatting. Creating the draft in Slack is the next step, and the command makes it conditional with the words "Once the user approves." Until you approve the text, Claude is not meant to save it to Slack.